"Where to Look Next" is the part of the Component View breakout rooms reference that points to three other files. The reference belongs to the partner-built Zoom plugin for Claude in Anthropic's knowledge-work-plugins repository and concerns the Zoom Meeting SDK for web. The files are:

- `meeting-sdk/web/component-view/SKILL.md`, for the feature support table and the Component View reference
- `meeting-sdk/web/client-view/SKILL.md`, for Client View examples, which often show breakout room API methods on `ZoomMtg`
- `meeting-sdk/references/breakout-rooms.md`, for cross-platform breakout room notes